The setup component of the MCP tunnel stack in Claude Enterprise can't tell whether your own CA or domain matches the tunnel. On Argo CD that matters, because full syncs rerun the component. Edit `tunnel.domain` or the CA's Secret, let setup run, and the running pods may be handed a certificate that the tunnel doesn't trust. For installs with your own CA, turn those runs off once the first sync is done by setting `setup.skip` to `true` in the chart values and syncing once more.